**I've built review pipelines before, but not on Claude Managed Agents. How should a lead agent split a code change with reviewer and test agents?**

In a multiagent session (beta), the engineering lead's `system` prompt can lay out this sequence:

1. The lead makes the change itself.
2. In parallel, it sends the changed paths and invariants to three Concurrency reviewer threads, and the module path and test command to a Test writer.
3. It merges and de-duplicates the reviewers' findings.
4. It checks each finding against the code before acting on it.
5. It fixes the code and has the Test writer re-run.

Design decisions and the final summary stay with the lead. A thread is an agent's isolated conversation, and one rostered agent can be spawned many times, so the three reviews need just one reviewer agent.